**Post-incident review: a transcript job that outgrew Claude Haiku 5.5's synchronous limit**

*Summary.* A media archive uses Claude Haiku 5.5 (`claude-haiku-5-5`) to turn long recording transcripts into structured segment lists. One collection needed about 210k tokens of output in a single response, and the design assumed this would fit because the model's context window is 1M tokens.

*Cause.* The team confused the context window with the output cap. On the synchronous Messages API, Claude Haiku 5.5 produces at most 128K output tokens. The higher ceiling of 300k output tokens needs two things together: the request goes through the Message Batches API, and it carries the beta header `output-300k-2026-03-24`. The job met neither condition.

*Other findings.* Reading the request builder turned up two more problems.

1. A shared helper attached `temperature` and `top_p` to every call. Requests to Claude Haiku 5.5 should leave out `temperature`, `top_p` and `top_k` alike.
2. A code comment claimed that the model does no thinking unless asked. On Claude Haiku 5.5, adaptive thinking is active by default: the model itself decides when to think and how much. The `effort` parameter steers the depth, and its default on the Claude API is `medium`.

*Actions.*

- Large collections move to the Message Batches API with the `output-300k-2026-03-24` header, and the runbook records that the 300k limit is a beta feature. Batch requests also cost 50% less on input and output.
- The helper stops sending the three sampling parameters to this model.
- The comment is corrected, and `effort` becomes an explicit setting in the job's configuration.
- Any collection expected to exceed 300k output tokens is split into several requests.